**Q: Is the agent I get from the Agent SDK a simplified imitation of Claude Code? I assumed the real logic stayed in Claude Code itself.**

It isn't an imitation. When you start an agent with the Claude Agent SDK, in either TypeScript or Python, the SDK runs the same execution loop that powers Claude Code. That loop has a simple shape: Claude evaluates your prompt, calls tools to take action, receives the results of those calls, and repeats until the task is complete. With a prompt such as "Fix the failing tests in auth.ts", for example, Claude can run the tests, read the files, make an edit, and run the tests again before it answers.